"I want to know each time the history gets squeezed, and I want to choose the size at which it happens," says the developer of a genealogy agent that searches parish records.

Both needs fit in one edit of threshold compaction, a beta Messages API feature that summarizes older context. `trigger` sets the size (at least 50,000 input tokens), and `pause_after_compaction` stops the request after the summary. In Python:

```python
TRIGGER_THRESHOLD = 100_000
n_compactions = 0

response = client.beta.messages.create(
    betas=["compact-2026-01-12"],
    model="claude-opus-5-6",
    max_tokens=16000,
    messages=messages,
    context_management={
        "edits": [
            {
                "type": "compact_20260112",
                "trigger": {"type": "input_tokens", "value": TRIGGER_THRESHOLD},
                "pause_after_compaction": True,
            }
        ]
    },
)

if response.stop_reason == "compaction":
    n_compactions += 1
    messages.append({"role": "assistant", "content": response.content})
```

Each pause raises the counter by one and stores the response as an assistant message. The count can then drive a total token budget. This check misses a pause where safeguards block the summary, since the stop reason is then `refusal`; looking for the `compaction` block catches every pause.